**Shutting off access at the end of a project**

A consulting engagement has ended, and Ana needs Claude to stop reaching the project's systems from Slack. She also has to tell her manager when access really ends.

With Claude Tag's Federated agent access, she removes the connection in the console. Claude stops using a removed gateway at once, and a removed cloud role or authorization server within about a minute. Anything already issued runs out on its own schedule:

| Already issued | Lasts |
| :- | :- |
| Identity token (the signed token Claude presents) | 10 minutes from when it was issued |
| Exchanged AWS credentials | 1 hour, the role session length |
| Exchanged Google Cloud credential | As long as Google Cloud issued it for |
| Access token from your authorization server | The `expires_in` your server returned |

For an AWS role, Ana should allow for that 1-hour session in her answer.